# Exercise with solution: renumbering on a full IP allowlist

**Problem.** An organization's IP allowlist is on and holds 1,000 ranges. Of these, 400 carry traffic that must move to 400 new ranges, and 200 are unused. Plan the writes to the Claude Admin API's `POST /v1/organizations/ip_allowlist` (beta header `admin-ip-allowlist-2026-10-22`), where each write sends the whole list.

**Constraints.** The list can't grow past 1,000 ranges (400 `ip_allowlist_too_many_ranges`). Every added or removed range is one change, and a request allows 450 (400 `ip_allowlist_too_many_changes`). A range in use stays listed until its traffic has moved.

**Solution.** A full list can't hold old and new ranges side by side, so space comes first.

| Write | Action | Changes | Size after |
| --- | --- | --- | --- |
| 1 | Remove 200 unused ranges | 200 | 800 |
| 2 | Add 200 new ranges | 200 | 1,000 |
| 3 | Remove the 200 vacated ranges, add the other 200 new ones | 400 | 1,000 |
| 4 | Remove the last 200 old ranges | 200 | 800 |

After writes 2 and 3, wait about 15 minutes, confirm that the apps and traffic work from the new ranges, and then move them. A successful call to the allowlist endpoints is no evidence, because they follow a change within seconds.

Build each write from the previous response. Every intermediate list takes effect, so each one must contain your own address, and removals must come from an address that stays listed.

**Variation: no unused ranges.** Combine several ranges into one broader range. An added range can be at most `/8` for IPv4 or `/32` for IPv6; anything broader returns 400 `ip_allowlist_range_too_broad`, with the range to split in `ip_range`. A range or list already over these limits can stay, but an over-limit range can't be added back once removed.